A build server's config file was overwritten overnight, and the incident responder needs to reconstruct which commands Claude Code ran on a developer's machine and which files it touched.

Claude Code's OpenTelemetry events hold this detail when `OTEL_LOG_TOOL_DETAILS=1` is set:

```bash
export OTEL_LOG_TOOL_DETAILS=1
```

For calls that executed, she queries the `tool_result` event. For Bash commands that were rejected, she queries `tool_decision`. On both events, the key attribute is `tool_parameters`. The `tool_input` attribute appears only on `tool_result`, so she won't find it on a rejected command's decision event.

Reading the two events together gives her a timeline of the calls that executed and the Bash commands that were stopped.